A travel agency translates hotel descriptions by submitting them to Claude as one large group. Looping over the output in PHP, the developer wants to reach Claude's reply for each hotel and log why generation stopped, without assuming that every request went through. The Message Batches API in the Claude API, which runs many message requests as a batch, wraps each outcome in a `result`. The PHP SDK pattern has two steps: check that `$entry->result->type === 'succeeded'`, then access the message at `$entry->result->message`.

```php
foreach ($client->messages->batches->resultsStream($batch->id) as $entry) {
    if ($entry->result->type === 'succeeded') {
        echo $entry->customID, ': ', $entry->result->message->stopReason, "\n";
    }
}
```

The check comes first because the type can also be `'errored'`, `'canceled'` or `'expired'`. For a succeeded entry, she reads `stopReason` from the message.